Claude Design covers several stages of design work once it is set up. A team member can describe a UI and get a working interactive prototype. It also designs microsites and landing pages as polished single-page sites. For revisions, people annotate designs with inline comments directly on the canvas and ask Claude to implement the changes. For engineering hand-off, it exports design intent for use with Claude Code or the team's existing development workflow.